The `formatting-standards.md` reference of the Pitch Agent's pitch-deck skill, in Anthropic's anthropics/financial-services repository, names five elements that are common on pitch deck slides. They are header sections with titles and subtitles, content boxes with label sidebars, tables for structured data, charts for visual data representation, and footnote bars at the slide bottom. It adds that the specific layout should follow the template provided.